After moving a research chatbot onto a company server, an operations engineer named Dev gets a complaint: the bot says it is starting work, then the page shows a network error where the report should be. The bot is the Chat SDK × Claude Managed Agents quickstart.

Its `/api/chat` response stays open for the whole research turn, minutes at a time. An acknowledgment followed by a network error instead of the brief means something between the browser and the server reaped that long-lived response. A reverse proxy or load balancer will cut a quiet response at its own default, often 60 seconds.

Dev has two options: hit the server directly, or raise the proxy's idle timeout for this route. The research was not lost, because the turn finished server-side. Reopening the chat from the sidebar shows the result.